**When a limit, rule, or hook refuses a step in a Claude Code watch**

While Claude follows up on a pull request from your Claude Code session (a watch, started by `/ship` or `/steward`), some of its steps can be turned down. The refusal can come from the limits placed on the watch, which Claude's messages call "the fence", or from a rule or hook that you set. A step attempted after the watch has already ended gets the same response. In each of these cases the session shows `Claude Code did not run this` or `Not run · permission denied`.